A blank entry can be informative when comparing Claude models: a model listed without a value here does not support the parameter. Where a value appears, it varies. Fable 5.2 and its verification-only twin Mythos 5.2 show `high`, while Opus 5.6, Sonnet 5.6 and Haiku 5.5 show `medium`. The entry in question is default effort, the Claude API default for the effort parameter that steers adaptive thinking.